Chen copied a two-command fix for a Windows revocation error onto a lab workstation. Both commands ran silently, but the plugins from his institute's self-hosted git server, on port 8443, still won't load.

The commands named GitHub's address. In Claude Desktop on 3P, the workaround for `CRYPT_E_NO_REVOCATION_CHECK (0x80092012)` applies to one server. For a plugin marketplace entry with `"source": "git"`, replace `https://github.com/` in both commands with `https://`, the host name and any port from the entry's `url`, and a closing slash. On each device, in a terminal opened as an administrator:

```powershell
git config --system http.https://git.example.com:8443/.sslBackend schannel
git config --system http.https://git.example.com:8443/.schannelCheckRevoke best-effort
```

Chen then clicks **Retry** in the **Plugins** page banner. If the error stays, he checks the address again, because git gives no warning when it doesn't match. Git still refuses a certificate that Windows finds revoked.